The Better Stack dashboard on the wall of a game studio's office shows the right data, but Hana, the producer, finds it hard to read. The lines share similar colors, a big number stays the same shade whether things are fine or bad, and a gauge's range doesn't fit its values.

Fixes of this kind are the subject of chart-styling, one of the skills in the Better Stack plugin for Claude. According to the plugin's marketplace listing, it is a reference for Better Stack chart styling and advanced settings. The listing names series colors and order, number chart coloring thresholds, heatmap color categories, gauge bounds, y-axis tuning and custom units among its topics. Hana's three complaints map onto series colors, number chart coloring thresholds and gauge bounds.